**Q: Our org doesn't review plugins. I clicked "Publish to org" in Claude a minute ago and my teammate still can't find it. Did it fail?**

Probably not. In a Team or Enterprise organization that doesn't require review, publishing puts the plugin in the organization's library, where everyone in the organization can install it. One condition can delay that: if your organization has security scanning turned on, the plugin isn't listed for other people until it passes the scan. That usually takes a few minutes.

Have your teammate look again shortly on the Discover tab under Customize > Plugins, which is where available organization plugins show up.